**Q: Segments and topics in the Resend connector for Claude have the same set of operations, don't they?**

Not quite, since the two lists differ by one operation. For audience segments, Resend's listing in the Claude marketplace names four operations: create, list, get and remove. For subscription topics, it names five: create, list, get, update and remove. Update therefore appears for topics but is not among the operations named for segments. The tools for making new ones are `create-segment` and `create-topic`. The connector also manages a contact's segment memberships and topic subscriptions, with tools that include `add-contact-to-segment`.